Ask Analytics, the connector between Claude and Rystad Energy's analytics library, is read-only. It finds documents and reports when the library was last synced, and it never modifies data in the user's Rystad account, which the user signs in to with existing Rystad credentials.